**Opt in from the first request**

Enabling server-side cache comparison only after misses appear does not explain the turn just past. If the earlier Claude API request did not opt in, the typical answer is `previous_message_not_found`, and nothing is compared. An earlier request from a different workspace, or one that is too old, usually ends the same way. On platforms with cache diagnostics, keep the chain unbroken by sending the `diagnostics` object each time, with `null` at the start and this afterwards:

```json
"diagnostics": {"previous_message_id": "<id of the previous response>"}
```